**Is the token given at session creation fixed for good?**

No. When a Claude Managed Agents session (beta) was created with `ghp_your_github_token` on its mounted GitHub repository, that value can be rotated later on the same session. The Java steps are to find the repository's resource ID, here the first listed resource, and to send the replacement token for that resource. The method that applies it is `client.beta().sessions().resources().update(...)`, with a `ResourceUpdateParams` argument.

```java
var listed = client.beta().sessions().resources().list(session.id());
var repoResourceId = listed.data().get(0).asGitHubRepository().id();

client.beta().sessions().resources().update(repoResourceId, ResourceUpdateParams.builder()
    .sessionId(session.id())
    .authorizationToken("ghp_your_new_github_token")
    .build());
```